Amara looks after a university computer lab and installs editor extensions herself from a prepared image. She doesn't want Claude Code adding one when a student connects it to the editor.

Setting `CLAUDE_CODE_IDE_SKIP_AUTO_INSTALL` to `1` stops Claude Code's `/ide` command from installing the IDE extension. It has the same effect as setting `autoInstallIdeExtension` to `false`. In a `settings.json` file, the variable goes under `env`:

```json
{
  "env": {
    "CLAUDE_CODE_IDE_SKIP_AUTO_INSTALL": "1"
  }
}
```

Some lab machines still run older releases. Claude Code versions before v2.1.318 also install or update the extension when `claude` starts in a VS Code, Cursor or Devin Desktop terminal, and the same variable stops that behavior too.